A WordPress plugin's directory images in `.wordpress-org/` consist of an icon, a banner and screenshots that correspond to the captions written in `readme.txt`. These can be created, or brought up to date, from a local site and headless Chrome. The Claude marketplace listing for WP Repo Standard assigns this job to the plugin's component named assets, one of four that it includes.